**Q: tau2-bench: Python 3.12 or 3.13?**

Prefer 3.12 when it is available. The `pyproject.toml` of tau2-bench, Sierra's benchmark for agentic tool use, permits both versions, but Python 3.13 removed the `audioop` module from the standard library and tau2's base install imports it unconditionally. The τ-bench setup guide in Anthropic's anthropics/cwc-workshops repository therefore makes one extra step mandatory on 3.13: install the `audioop-lts` backport after installing tau2 itself.

```bash
pip install -e .
pip install audioop-lts
```

Until the backport is in place, every `tau2 run` on 3.13 crashes with `ModuleNotFoundError: No module named 'audioop'`. On Python 3.12 the extra package is not needed.